`backend.goto` is the function of your own browser wrapper that does the work of `navigate` in Anthropic's example driver for Claude's browser toolset (beta, Python and TypeScript SDKs). It receives `input.url`, which is `"back"`, `"forward"`, `"reload"`, or a URL that the URL policy allowed, exactly as Claude wrote it. For that reason `goto` adds `https://` to a URL with no scheme, matching the example policy. `navigate` then reports the page's `url`, `status`, and `title`.

```typescript
const page = await this.backend.goto(input.url, input.tab_id);
return { url: page.url, status: page.status, title: page.title };
```